**Q: We're planning to switch our Claude Platform on AWS workloads to Claude Opus 5.6 next sprint. A few of them run under Zero Data Retention today. Can I just change the model everywhere?**

Hold off on the workloads that need Zero Data Retention (ZDR) until you have an answer from your Anthropic account representative. Claude Opus 5.6 is one of the Covered Models, and Covered Models require 30-day data retention unless your organization qualifies to use them under ZDR. Having a ZDR arrangement doesn't settle that, since such an arrangement might not apply to every model. The representative can tell you whether you qualify.

If you don't, there are two paths. Leave the ZDR-dependent workloads on a model that doesn't carry the 30-day requirement, or look into the other ways Anthropic offers to use a Covered Model.